**Reading the logs to confirm who is handling git**

Hana is on call for a fleet of Claude Code self-hosted runners (public beta, Team and Enterprise plans) that were just changed to let Anthropic handle git. She wants proof in the logs that the change took effect.

Two lines tell her. A runner started with the Anthropic git proxy prints this at startup:

```
Registering as opted in to Anthropic-managed git (--use-anthropic-git-proxy)
```

That line shows only the opt-in. Anthropic then decides session by session whether to serve git. For each session it serves, a runner on Claude Code v2.1.267 or later logs a `[runner:session]` line containing `governed git ACTIVE`. A session that Anthropic doesn't serve fails to start, so Hana can see the startup line and still find failed sessions on the same runner.